**Q: I save each transcript as one long string per case. Will the hill-climb report handle that?**

That isn't the expected format. For the claude-api skill's `/claude-api hillclimb` reports, a trace file is a JSON list of turns, each with `role` and `content`:

```json
[
  {"role": "user", "content": "..."},
  {"role": "assistant", "content": "..."}
]
```

With the full viewer (`build-report.mjs`), a well-formed transcript appears as distinct turn cards. A transcript displayed as a single blob of text means the trace format is wrong. The lite report links to trace files, so there you open one directly and confirm that it is a list of `{role, content}` turns. Spot-check one transcript this way after each round.